**Where the embeddings come from when Claude is the LLM**

Two separate models share the work in the Claude Cookbook's multi-document agents notebook, a Python LlamaIndex recipe dated March 2, 2024. Claude Opus 5.5 fills the LLM role, and a different model, taken from Hugging Face, creates the embeddings. That embedding model is `BAAI/bge-base-en-v1.5`. The notebook brings it in with `from llama_index.embeddings.huggingface import HuggingFaceEmbedding` and instantiates it as `embed_model = HuggingFaceEmbedding(model_name="BAAI/bge-base-en-v1.5")`.